**Comparison: three ways to handle permissions in Claude Code**

Anthropic's March 24, 2026 announcement of auto mode placed it between two existing options. The table summarizes Anthropic's account of each.

| | Default permissions | Auto mode | `--dangerously-skip-permissions` |
|---|---|---|---|
| Checks on actions | Every file write and bash command asks for approval | A classifier reviews each tool call before it runs | Permission checks are bypassed |
| Long tasks | Frequent human approvals are requested | Longer tasks run with fewer interruptions | Permission checks are skipped |
| Risk | A safe, purposefully conservative default | Reduced compared to skipping, but not eliminated | Can be dangerous and destructive |
| Environment advice | None given | Isolated environments are recommended | Should not be used outside isolated environments |

The default setting favors oversight. Its drawback is practical: a developer cannot launch a large task and leave, since Claude will keep stopping to ask for approval.

Anthropic describes auto mode as "a middle path" and as a safer long-running alternative to the skip flag. The comparison Anthropic draws on risk is with skipping all permissions, and on that measure auto mode introduces less of it. Some risk remains, and Anthropic continues to recommend isolated environments for auto mode as well.

Auto mode also carries a possible overhead. Anthropic notes that it may have a small effect on how many tokens are consumed, on cost, and on the latency of tool calls.